A Go service that drafts novels chapter by chapter deletes its stored history each time the API stops to condense the conversation. One day the summary comes back as an empty string, and the plot is gone.

The service uses threshold compaction, the beta `compact_20260112` edit in the Claude Messages API (header `compact-2026-01-12`), with `pause_after_compaction` enabled to stop after summarizing. The pause happens even when no summary is written. In that case the `compaction` block's `content` is `null`. SDKs represent this differently: Python gives `None`, Ruby `nil`, Java `Optional.empty()` and Go `""`. The field is named `Content` in C# and Go.

A pause alone therefore doesn't prove that a summary exists. The Go code should check `Content` for `""` and, when it is empty, keep the original messages for the continuing request.